Answering HR and payroll questions, finding workforce insights and completing common Paycor workflow tasks are the jobs that Paycor's AI-powered assistant helps with, as its marketplace listing describes them. That assistant is called WISE Assistant. People who want it inside Claude can find it in the Claude plugin marketplace on claude.com, where the plugin goes by the name Paycor WISE Assistant.